**Which workloads benefit from Claude Opus 4.8 sticking so closely to the wording of a prompt?**

Three kinds generally perform better: structured extraction, pipelines where you want predictable behavior, and API use cases whose prompts have been carefully tuned. The upside of the literalism is precision and less thrash.

Claude Opus 4.8 does not infer requests you didn't make. Suppose a pipeline step asks for the product name and price from each catalog listing. The model takes that as the job and does not guess at further tasks you might have wanted.

The same trait means you must ask for everything you need. An instruction given for one item is not silently extended to others, particularly at lower effort levels, so state the scope whenever a rule should apply broadly.